**Thread error details with only an `error_code` (Claude Messages API)**

`ThreadAlreadyContinuedErrorDetails`, `ThreadContinueInFlightErrorDetails`, `ThreadFingerprintMismatchErrorDetails` and `ThreadNotFoundErrorDetails` are four error-detail objects in Anthropic's Claude Messages API. Each one has a single field, `error_code`, fixed to one string. In the same order, those strings are `"thread_already_continued"`, `"thread_continue_in_flight"`, `"thread_fingerprint_mismatch"` and `"thread_not_found"`. None of the four defines any further field.

```json
{"error_code": "thread_not_found"}
```